**Claude quoted a message from a public Slack channel we never invited it to. How, and can I turn that off?**

Claude Tag can search public channels by keyword, the same way any Slack user can. It can't read a channel's full history unless it has been added to that channel.

No setting turns workspace search off, but you can shrink it. The **Channels Claude can search** setting narrows search to channels Claude is in, and changing it takes an Owner of your Claude organization. The reverse limit applies in channels that include guests: search is unavailable there, and no setting enables it.